**`breakPromptCache` for sections and tool descriptions**

`breakPromptCache: true` is a field that a Claude Code mod's hook returns to send a changed system prompt section or tool description into a running conversation. It requires Claude Code v2.1.321 or later. The mod first calls `$.ui.invalidate` so that its hook runs again. The changed text reaches Claude on the next turn, and the prompt cache starts over, which makes that turn slower and more expensive.

```js
$.ui.invalidate('prompt.section')
// the prompt.section hook returns:
return { text, breakPromptCache: true }

$.ui.invalidate('tool.describe')
// the tool.describe hook returns:
return { description, breakPromptCache: true }
```